A security architect at a manufacturing company is sketching defenses for a new AI agent on a whiteboard and wants to know which kinds of protection belong in the picture. Anthropic describes its own arrangement on the page for its webinar "How Anthropic secures its agents," scheduled for January 20, 2027. The company says it stacks three layers. The first is the model and its safeguards. The second is the controls that the user runs. The third is monitoring. Anthropic stacks them because it assumes any single layer can fail, and because it says human approval alone won't catch every case of overreach, hijacking and misuse. The architect can draw the same three bands on her whiteboard and check what her design puts in each one.